**Where a protocol states its design type, arms and sites**

Whether a trial is randomized, placebo-controlled, double-blinded, parallel, open-label, dose escalation, dose-ranging, adaptive, cluster randomized, group sequential, multi-regional, or a superiority or non-inferiority design should be described in one place. Alongside it go the hypothesis, trial phase, bias-minimizing methods, number of groups/arms, intervention duration, single or multi-site status, intervention name(s) and any sub-study names. In `FDA-Clinical-Protocol-Template.md`, from the anthropics/healthcare clinical-trial-protocol skill, that place is Section 4.1, Overall Design.